Designing the log table for a crossword-generation service, a developer asks which columns would let someone later answer three questions about any Claude call: which call was it, whose account made it, and where did it run? The current plan is to generate a local UUID and guess the rest from environment variables.

The Claude API already answers all three in its response headers:

- `request-id` identifies the request with a globally unique value such as `req_018EeWyXxfu5pfWkrYcMdjWG`. This is the value to include when contacting support about that request.
- `anthropic-organization-id` gives the ID of the organization that the request's credential belongs to.
- `anthropic-workspace-id` gives the ID of the workspace that the credential resolved to, for example `wrkspc_01AbCdEfGhJkLmNpQrStUvWx`.

Three columns filled from these headers record what the API itself reported for each call.